A podcast network wants to rerun last year's show-notes experiments on exactly the models recorded in its lab notebook: Sonnet 5.5, Sonnet 5 and Sonnet 4.6. The notebook holds only those friendly names, and the developer needs strings that the Claude API accepts.

When a version is named, its own model ID applies. Claude Sonnet 5.5 is `claude-sonnet-5-5`, Claude Sonnet 5 is `claude-sonnet-5`, and Claude Sonnet 4.6 is `claude-sonnet-4-6`. None of them should be swapped for `claude-sonnet-5-6`, which is what a bare "sonnet" means. The Models API returns each model's display name, so the mapping can be checked with the Python SDK, where `client` is the SDK client:

```python
for model_id in ["claude-sonnet-5-5", "claude-sonnet-5", "claude-sonnet-4-6"]:
    m = client.models.retrieve(model_id)
    print(m.id, m.display_name)
```